The Interceptors WG (working group) is listed as a related group in the charter of the MCP Scientific Computing Interest Group. The connection is that interceptors are a potential implementation path for two scientific needs in the Model Context Protocol (MCP): validating correctness and normalizing units between clients and servers. The charter calls this path potential and does not present it as a settled design.